**Blocking a site that was reached through a redirect**

An allowed address redirects to a host your rules forbid, and the browser loads it anyway. The fix belongs in your driver, which has to intercept the requests itself. The same holds for followed links and for requests a page issues on its own. The cause is the narrow view of the URL policy (`url_policy` in Python, `urlPolicy` in TypeScript) in the Claude SDKs' beta browser toolset: it sees `navigate` calls and no other way of opening a page.